A data analyst at a publishing house submitted a large bulk job to Claude last week. Today both the job and its output are missing, and he wonders whether a teammate's cleanup script removed them.

The compliance activity feed of the Claude Compliance API, `GET /v1/compliance/activities`, records this kind of removal. The activity type `platform_message_batch_deleted` means that a Message Batch was deleted, together with its results, via `DELETE /v1/messages/batches/{message_batch_id}`. That one call removes both, which would explain why the job and the output vanished together. Passing the type to the `activity_types[]` filter lists only these deletions:

```http
GET /v1/compliance/activities?activity_types[]=platform_message_batch_deleted
```

The `activity_types[]` filter cannot be combined with `exclude_activity_types[]` in the same request. The results cover the authenticated tenant: the caller's parent organization, or the organization itself when it has no parent.